Working with an AI involves two directions of traffic: you state what you want, and you judge whether the response gives you what you need. The AI Fluency framework, covered in Claude Academy's AI Fluency Framework Foundations course, has a name for each. Communicating your intentions clearly is Description, and evaluating what you receive is Discernment. The framework presents Discernment as the flip side of Description and joins them in a feedback loop that runs continuously.